**Q: My understanding is that the CoinMarketCap plugin for Claude is numbers only, so I'd need something else for headlines. Correct?**

No, news is part of it. CoinMarketCap MCP, offered as the CoinMarketCap plugin in the Claude marketplace, provides the latest crypto news, trending narratives and upcoming macro events. Its listing puts it this way: "Stay informed with the latest crypto news, trending narratives, and upcoming macro events." The tool list has a similarly named entry for each of the three: `get_crypto_latest_news`, `trending_crypto_narratives` and `get_upcoming_macro_events`. These sit alongside numerical data such as price quotes and global market metrics.